**Q: I've built agent loops with tools before, but never with thinking involved. What should I expect to see come back?**

Take an agent loop on Claude Opus 5 with one `get_weather` tool, where the request sets `thinking={"type": "adaptive", "display": "summarized"}` in the Python SDK. Adaptive thinking means Claude decides when and how much to reason, and the summarized display returns that reasoning as text. Ask Claude Opus 5 to plan a road trip out of San Francisco with two stops, weighing weather and drive time, and the output arrives in three parts. First come thinking blocks where Claude works through the trade-offs. Tool calls follow, checking each city. Finally, a text block gives the actual recommendation.